**Q: I unlinked our GitHub organization from Code Review and then linked it again. Now the All repositories option is off. Shouldn't relinking have put everything back the way it was?**

Relinking doesn't restore that setting. The Claude Code 2.1.319 release notes (November 6, 2026) reported a change to Code Review: unlinking a GitHub organization also turns off that organization's All repositories setting.

The setting stays off after you relink, until you turn it back on. If you want All repositories active again, switch it on yourself in Code Review once the organization is linked. Include that step whenever you plan to unlink and relink a GitHub organization.